**Authenticating to an MCP server with an API key or personal access token**

Some MCP (Model Context Protocol) servers accept a fixed token, for example a personal access token or an API key. To keep such a token in a vault, send it as `token` together with the server's URL as `mcp_server_url`; neither may be omitted. The token has to be between 1 and 8192 characters and match `^[^\x00-\x1f\x7f]*$`, which excludes control characters. In the beta Claude API endpoint `POST /v1/vaults/{vault_id}/credentials`, the credential type for this case is `"static_bearer"`.